**Removing a Plugin from a shell**

To permanently delete a Plugin in a `manual` marketplace from the command line, a Claude Enterprise organization needs the Plugin's ID and an Admin API key scoped to `write:plugins`. With those stored in `PLUGIN_ID` and `ANTHROPIC_API_KEY`, run:

```bash
curl https://api.anthropic.com/v1/organizations/plugins/$PLUGIN_ID \
    -X DELETE \
    -H 'anthropic-version: 2026-10-21' \
    -H "Authorization: Bearer $ANTHROPIC_API_KEY"
```

Since no beta header is sent, the `anthropic-version` header is required here. This curl command invokes the Delete Plugin endpoint of the Claude API's Plugins API.